Tomás manages a small accounting practice and can use a terminal, but he would rather be led through an installation than piece the commands together himself. He wants his workspace's agents reachable from a Claude chat.

The TypeScript MCP server for Claude Managed Agents, in the anthropics/claude-quickstarts repository, has a guided setup of three commands:

```bash
cd managed-agents/mcp-server-typescript
bun install
claude "walk me through setting this up"
```

The last command has Claude read the quickstart's `skill.md` and drive the rest. That file holds the mental model, the setup for both clients, gotchas and debugging notes. Claude asks which client Tomás is targeting and follows that path: stdio for Claude Desktop or Claude Code, or Streamable HTTP for claude.ai. Before starting, he needs Bun, the `ant` CLI 2.0 or later, and Anthropic authentication.